**Q: Isn't /handoff in the Rootly plugin for Claude only for end-of-shift notes?**

No, it covers two kinds of handoff. The plugin's listing in the Claude marketplace describes `/handoff` as "Prepare a Rootly shift or incident commander handoff". It can therefore prepare an incident commander handoff as well as a shift handoff. Unlike `/action`, `/alert`, `/announce`, `/brief` and `/cover`, it is not listed as an alias for a single skill. Two of the plugin's skills do related work: `on-call` prepares shift handoffs, and `incident-communications` drafts incident commander handoff updates from Rootly incident evidence.